**`data` came back empty and `data_refreshed_at` is `null`. Did my request to `/v1/organizations/analytics/cost` break?**

That combination is how the Usage and Cost Analytics API (in beta) signals that no data is available for any part of the range you asked for. Otherwise the field holds a timestamp, and it comes with every response from both `/v1/organizations/analytics/usage` and `/v1/organizations/analytics/cost`.

Read `data_refreshed_at` as a marker of how far the data has caught up. Usage that happened after that time is either missing or only partly counted. The timestamp is no guarantee of completeness in the other direction, though: usage from before `data_refreshed_at` might be missing or partial as well.